A developer who wants Claude Code to notice type errors and warnings once an edit is made, or to go to a definition and locate references, needs code intelligence plugins. The plugins are a requirement for those three abilities. Claude Code groups the abilities under a tool category named code intelligence, which sits beside its file operations, search, execution and web categories.